A sales-dashboard agent built on Claude draws charts and exports spreadsheets, and its eval transcripts contain screens of encoded characters wherever a chart appeared. The trace files are huge and nobody can see what was drawn.

For eval hill-climbing, raw base64 and binary blobs stay out of trace text, where they bloat the file and render as noise. Each image or binary payload is written to a sidecar file, and a markdown reference goes at the point in the turn where it appeared. Images use `![](<path from flow root>)`, and anything else gets a link:

```markdown
![](v1/files/q3_chart.png)
[export](v1/files/q3_sales.xlsx)
```

The report then shows a thumbnail, and the analyzer subagent that studies train traces can open the real file. A bare placeholder such as `<[binary: 12kB]>` is a fallback only for payloads not worth keeping.